Background work on an unapproved API key became harder for one kind of Claude Code session with version 2.1.326, released November 16, 2026. In most setups, an attempt to move the session to the background was refused. When the background service did not have the key, running `claude --bare --bg` ended in an error exit. Both changes applied to sessions that used the `--bare` flag.